# CEL expressions on Claude Tag network rules

Besides hosts, methods, paths and ports, a Claude Tag Bundle's network rule may carry an extra CEL expression, and the requests it covers satisfy that expression too. You can see it but not write it through the beta Claude API: the `match` body parameter of Create Bundle Domain offers `hosts`, `methods`, `path_patterns` and `ports`, with no way to supply the expression. It appears in the returned Bundle Domain as `match.condition`, a string, with null standing for no expression.